A text `CreateMessageResult` is how an MCP client delivers a plain written answer to a server's `sampling/createMessage` request. It holds one `text` block, the generating model's name and `stopReason` `"endTurn"`. The final answer that follows tool use has this same shape. The type is deprecated as of Model Context Protocol version 2026-07-28.

```json
{
  "role": "assistant",
  "content": {
    "type": "text",
    "text": "The capital of France is Paris."
  },
  "model": "claude-3-sonnet-20240307",
  "stopReason": "endTurn"
}
```